The resume command that Claude Code prints at exit identifies the session by its ID as of version 2.1.299, and no longer by its name. The stated reason is that nothing in a session name can then run when the line is pasted. Worktree sessions got a further adjustment: the printed command uses `-w` and `-r` if the long flags do not fit the terminal. If neither form fits for a kept worktree, rows above the command say where to run it.